The Compliance API is offered with Claude Enterprise alongside audit logs, and it includes audit log events. For Enterprise plans, it also provides transcripts of local Claude Code CLI and Desktop sessions. Claude Console/API has no audit log support. Claude Code does support OpenTelemetry, however, which organizations on Console can use even though audit logs are unavailable to them.